"Sign in and authorise" and "install it from the connector directory" are examples of steps Claude must not add when a setup row lacks them. Rewording a row is ruled out as well. In Anthropic's Claude for Manufacturing plugin, the `custom-connector` skill requires setup instructions to be quoted word for word from two tables: a setup-steps table for the four supported connectors, and a "Vendor-published MCP" table that covers Limble and Onshape. Both tables are in the file `reference/known-systems.md`.